**Where a Claude Code gateway's options come from**

An administrator who wants to change how developers reach the gateway from Claude Code needs to know when and where its options are loaded. They are read at boot, from `gateway.yaml`, the configuration file of the Claude apps gateway. Writing that file sits within a larger job: an OAuth client has to be registered with the identity provider, the gateway has to be deployed as a container on a platform such as Cloud Run or Kubernetes, and someone has to handle its ongoing operation, including upgrades and secret rotation.